**List Academy Enrollments: purpose and availability**

List Academy Enrollments is a beta endpoint of the Claude API, called as `GET /v1/organizations/academy/enrollments`. It returns the Academy Enrollments of an organization's members. An Academy Enrollment is a record of one member's progress in one Claude Academy course. Only Claude Enterprise organizations can use the endpoint. Claude Platform (Claude Console) organizations have no access to it, and neither do organizations with HIPAA readiness enabled.

```bash
curl https://api.anthropic.com/v1/organizations/academy/enrollments \
    -H 'anthropic-version: 2026-10-21' \
    -H "Authorization: Bearer $ANTHROPIC_API_KEY"
```